Giving a Claude project the value `CC-1042` for the tag `cost_code` from an outside system takes one request. The ID in the project's URL isn't the one to use, since the path expects the `claude_proj_` ID. The request goes to the Admin API, in beta for project tags on Claude Enterprise plans, and carries the header `anthropic-beta: ce-project-tags-2026-10-09`:

```
POST /v1/organizations/apps/projects/claude_proj_.../tags
Header: anthropic-beta: ce-project-tags-2026-10-09
Body: {"tags": {"cost_code": "CC-1042"}}
```